**How do I see what my coordinator told a subagent to do?**

*I'm debugging delegation in a Claude Managed Agents multiagent session and want the actual task text.*

Look for `agent.thread_message_sent` on the primary stream, which is the session-level event stream that shows the coordinator's trace. In Managed Agents (beta), this event means that the thread whose stream carries it sent a message to another thread. On the primary stream the sender is the coordinator, so the message is a task or a follow-up addressed to an agent.

The payload has what you need:

- `to_session_thread_id` is the receiving thread.
- `to_agent_name` is the receiving agent.
- `content` is the message itself.

On a subagent's own stream, the same event type means the subagent was the sender.